**Q: Long foreground sleep blocked in Claude Code on Microsoft Foundry. Expected?**

Yes, on Claude Code 2.1.310 or later. When Anthropic extended support for the Monitor tool to new setups, long foreground sleeps were blocked in those setups too. The setups are Amazon Bedrock, Google Cloud, Microsoft Foundry, and configurations where telemetry or nonessential traffic is disabled. Monitor, which works in all of these from the same version, gives Claude another way to wait. It runs a command in the background and sends each output line back to Claude, so Claude can wait on something like a build or a deploy and respond when an event occurs, instead of sleeping and checking back.